A site reliability lead has written a three-paragraph triage prompt for gateway errors. To launch it from an alert, she URL-encoded all of it into one link, which is now an unreadable wall of `%20` sequences that she re-encodes after each edit.

Her link is a Claude Code deep link, a `claude-cli://` URL whose `q` parameter carries the text to pre-fill in the prompt box. Claude Code skills offer a shorter route. She can store the long runbook prompt as a `/skill` in the repository, and the deep link's `q` parameter then only has to name that skill.

The link keeps `repo` set to the service's slug, such as `acme/web-gateway`, so the session opens in that repository. The `repo` parameter resolves only to clones Claude Code has already seen, so each responder needs to have run `claude` there once. The pre-filled text is sent only when the responder presses Enter.